**Q: The option says "Enter manually in a table", so I assumed tres-wallets-upload would open an interactive form for me. Is that how it works?**

No. For manual entry of on-chain wallets, the tres-wallets-upload skill in the TRES Finance plugin for Claude Code tells Claude not to render an HTML widget. Claude is to ask for plain text, one wallet per line:

```
Name | Address | Network | Tags (optional)
```

The skill's example:

```
Treasury Hot | 0xABCD...1234 | ETHEREUM | defi,treasury
Cold Storage | bc1q...xyz | BITCOIN |
```

If you don't know a network's exact name, type it as best you can. Claude is instructed to fuzzy-match it to the correct `ParentPlatform` value, the TRES enum of valid platforms.